**Code review: reporting tool results in an MCP `SamplingMessage`**

The change under review builds the message that returns tool output during Model Context Protocol (MCP) sampling. `SamplingMessage`, `ToolUseContent` and `ToolResultContent` are deprecated as of protocol version 2026-07-28 (SEP-2577), though they remain specified for at least twelve months. The assistant had issued two `tool_use` blocks with IDs `call_123` and `call_456`, and the second call failed. Submitted output:

```json
{"role": "user", "content": [
  {"type": "tool_result", "toolUseId": "result_1",
   "content": {"type": "text", "text": "Result 1"}},
  {"type": "tool_result", "toolUseId": "call_456",
   "content": [{"type": "text", "text": "City not found"}]}
]}
```

**Approved:** batching both results in one `user` message. A message's `content` may be one `SamplingMessageContentBlock` or an array of them.

**Wrong ID.** `result_1` was never issued. A `toolUseId` MUST match the ID from a previous `ToolUseContent`, whose unique `id` exists to pair results with calls.

**Wrong inner shape.** The single-or-array flexibility belongs to the message only. Inside a `ToolResultContent`, `content` is an array of `ContentBlock`, in the same format as `CallToolResult.content`, and it can hold text, images, audio, resource links and embedded resources.

**Unflagged failure.** `isError` is an optional boolean that defaults to false, so the second block reads as a non-error. Set it to true; the `content` then typically describes what went wrong.

```json
{"role": "user", "content": [
  {"type": "tool_result", "toolUseId": "call_123",
   "content": [{"type": "text", "text": "Result 1"}]},
  {"type": "tool_result", "toolUseId": "call_456", "isError": true,
   "content": [{"type": "text", "text": "City not found"}]}
]}
```